**Q: I'm building our SIEM mapping for Claude for Government. Do I need a second call to turn user events into names from our directory?**

No extra lookup is needed. Each `user.*` event from the Claude for Government Compliance API has two top-level fields for the user the event concerns. `user_id` is the Claude for Government user ID, written in the same `usr_` format as `actor.user_id`. `user_email` is that user's email address as it stood when the event happened.

```json
"user_id": "usr_00000000-0000-0000-0000-000000000002",
"user_email": "person@agency.example.com"
```

Map from these fields to your directory, and remember that the address reflects the time of the event.